`/kb-article` is the command in the Customer Support plugin for Claude that creates self-service content from resolved cases. The plugin, which is offered in the Claude marketplace, can turn issues that have been resolved into knowledge base articles. The stated purpose of those articles is to reduce future ticket volume.

```
/kb-article
```